During a large refactor, a game-tools programmer notices that one of Claude's subagents has spawned a subagent of its own, and that inner agent is taking far too long. He wants the rest of the work to move on, but he finds no **Run in background** action under it.

In the Claude Code VS Code extension, **Run in background** appears only for subagents that the main agent spawned. A nested subagent, one that branches from another subagent in the agent map, doesn't get the action.

He can end it early instead. He opens the agent map, clicks the nested subagent's row, and then clicks **Stop agent** on its card. A subagent that was waiting for the stopped one then continues.